The audit log export in claude.ai is significantly narrower than Anthropic's Compliance API, in three ways. Its lookback window is capped, its only output is a CSV download, and it gives no access to chat, file, or project content. Teams with ongoing programmatic use should standardize on the Compliance API instead of the export.